**Can I test moving a unit earlier without breaking my course?**

*Claude already mapped my macro syllabus as a dependency graph. Now I'm tempted to pull one unit forward by a month, but I'm nervous about what that does to everything after it.*

You can try the move on the map before committing to it. Name the change in the same chat and ask Claude to redraw the dependency map. Any topic that loses a prerequisite under the new order lights up, so the damage is visible at a glance. A prompt for this looks like:

```
Redraw the map with Money & Banking in Week 4 instead of Week 8. Show me what downstream topics lose a prereq.
```

Swap in your own topic and week numbers.